Which versioned documents did a given assistant reply create or revise? For a Claude Enterprise chat, the Compliance API's Get chat messages response answers that per message. This Python loop prints them from the parsed JSON in `chat`:

```python
for message in chat["chat_messages"]:
    for item in message.get("artifacts") or []:
        print(item["title"], item["artifact_type"], item["id"], item["version_id"])
```

A Markdown document shows `text/markdown` as its type, and code is another example of such a document. Code artifacts with `cart_` IDs never appear in this output, and Research reports may not. The field being read is `artifacts`, typically found on assistant messages.